Which Claude Tag feature handles taking back access that Claude was given in a Slack channel or workspace? The same one that serves a pipeline handing teams their tools, an administrator revising the instructions for a set of tools, or an organization that wants identical access for Claude in several channels or throughout a workspace. All of these needs point to Bundles: named sets of access, with optional instructions, attached to channels or workspaces. Claude Enterprise organizations, and no others, can manage them with the beta Claude Tag API.